# Loud and quiet failures in a computer use migration

Moving a Claude API integration from the beta `computer_20251124` or `computer_20250124` tool to the `computer_toolset_20260801` toolset changes several behaviors. Some oversights produce a rejection, while others let the program run with different behavior.

## Mistakes that the API rejects

The toolset's entry in `tools` is identified by its `type`. Five fields from the older entry are refused: `name`, `display_width_px`, `display_height_px`, `display_number` and `enable_zoom`. All of them must be deleted.

Oversized images are refused as well. When a screenshot or zoom image exceeds the model's image limits, the toolset rejects it and does not downscale it. The application resizes the image before returning it and continues to scale Claude's coordinates back to the real screen.

The `fine-grained-tool-streaming-2025-05-14` beta header cannot accompany the toolset. A request that combines the two gets a 400 error.

## Mistakes that raise no error

Deleting that streaming header clears the 400 error, but it is half of the fix. Each user-defined tool that needs fine-grained streaming must have `eager_input_streaming: true`. When the field is absent, fine-grained streaming is off and the API reports nothing.

The `key` member, one of the toolset's individual tools, accepts an optional `repeat` count from 1 to 100. A handler written to ignore unfamiliar fields presses the key a single time, whatever count Claude requested, so the handler has to read and honor `repeat`.

## An option that changes location

The `defer_loading` option isn't supported on the toolset entry itself. It moves into the entry's `configs` object, which holds per-member settings, and every enabled member must receive the same value.